**Reaching Claude from the OpenAI SDK or from Swift**

A developer who wants to try Claude or compare it with other models using the OpenAI SDK can send calls to the Claude API through a layer intended for that kind of evaluation, named OpenAI SDK compatibility. Someone writing Swift who wants Claude to serve as a language model inside Apple's Foundation Models framework has a package for the purpose, the Messages API feature called Apple Foundation Models.